Validating a cost change on the Claude API spends real money on model runs and takes someone's time. A change that could trim only a sliver of the bill, or that would save less than its testing costs, is better left alone. Expect this to rule out the majority of levers for a particular application. A cost report should state where its shortlist stops, and that cutoff marks which levers earn an eval cycle.